**What custom retention leaves out**

Four kinds of data fall outside a Claude Enterprise organization's custom retention setting: scheduled task runs, standalone Cowork cloud sessions, memory of members who have left, and Cowork history kept on a member's computer. Conversations and any cloud sessions begun inside them do follow that setting (30 days at minimum) or deletion by the member. The conversation is also the basis for export, sharing, chat history, and the Compliance API. These rules apply to Chat and Cowork unified, the unified Claude experience.